# Briefing: What Anthropic Said About Claude Opus 5.5 in "Opus 5.5 for Work"

**Subject.** "Opus 5.5 for Work" is an on-demand webinar from Anthropic about using the Claude Opus 5.5 model at work. Its page announced that Claude Opus 5.5 was available and made three main claims about the model.

**Positioning.** Anthropic described Claude Opus 5.5 as "our most capable Opus model for everyday work." The description has two limits built into it: the ranking is among Opus models, and the area is everyday work.

**Cost.** According to Anthropic, Claude Opus 5.5 costs about 40% less than Claude Opus 5. The figure is approximate, and it applies to typical workloads billed by token, meaning workloads charged according to the tokens they use. Usage credits are included in the claim.

**Behavior.** Anthropic's webinar page says that Claude Opus 5.5 "communicates more naturally." The page also points to model improvements in three areas:

- writing
- analysis
- collaboration

**Speakers.** Three Anthropic staff members are featured. Amelia Pedone works in Customer Success, Nathan Wu works in Applied AI, and Nicholas Lin is Head of Product for Financial Services. The invitation said the team would look at what had changed in Opus 5.5, show practical use cases that viewers could start with right away, and leave time for Q&A at the end.